**Expiry errors for MCP state handles**

An expiry error is what a Model Context Protocol (MCP) server should return when a tool call refers to a state handle that has expired or is unknown. A handle is the string a creation tool returned earlier to identify server-side state. The response should be a tool execution error, a tool result with `isError: true`, saying what is wrong with the handle so that the model can recover by creating a new one. Specification version 2026-07-28 gives this as non-normative guidance.